Test server checks for sign-up from a connector, a flow in the signing in with Claude beta, begin after you deploy your changes there. They require a browser that isn't logged in to your product. They also require a Claude account that meets two conditions at once: its email address has no account on the test server, and that address appears on the test app's **Test users** list.